**Token caching in middleware: the Zoom plugin's S2S OAuth with Redis example**

The partner-built Zoom plugin in the anthropics/knowledge-work-plugins repository includes an oauth skill with an example titled "S2S OAuth with Redis Caching (Production Pattern)". S2S stands for Server-to-Server. The example is an Express app that calls the Zoom API and keeps its access token in Redis.

The token work happens in a middleware function named `tokenCheck`, which runs before the route handler. When a request reaches a protected route such as `GET /api/users`, `tokenCheck` first asks Redis for a cached token. If Redis has none, the middleware requests a new token from Zoom and stores it with a TTL (time to live, after which Redis drops the key). The TTL is the `expires_in` value from Zoom's token response minus 10 seconds:

```javascript
const setToken = async (redis, { access_token, expires_in }) => {
  // Cache with TTL (10 second buffer before actual expiration)
  await redis.setex('access_token', expires_in - 10, access_token);
};
```

Because of the subtraction, the cached copy disappears 10 seconds before the token itself expires. The example lists this 10-second buffer among its benefits and says that it prevents race conditions.

Once the middleware holds a token, whether cached or new, it attaches the token to the request object as `req.headerConfig`:

```javascript
req.headerConfig = {
  headers: {
    Authorization: `Bearer ${token}`
  }
};
```

The route handler then passes `req.headerConfig` along when it makes its Zoom API request, so the handler contains no code for fetching or caching tokens.